**Aren't tools only for calling real functions? I just want Claude to return data in a fixed JSON shape.**

Tools cover that case too. In the beta Claude Messages API, tools serve workflows that run client-side tools and functions, and they also serve the more general need of getting the model to produce a particular JSON structure.

The mechanism is the tool definition's `input_schema`, a JSON Schema for the `input` that the model produces in a `tool_use` content block. Define a tool whose schema is the structure you want and read the `input` from the response. For instance, a schema with a required string property `ticker` can yield `"input": {"ticker": "^GSPC"}`. Returning a `tool_result` to the model afterward is optional.